A company that offers Claude to its own customers can have an Enterprise Frontier Safeguards (EFS) Amazon S3 bucket dedicated to one of them. That bucket's IAM roles need narrowing, since otherwise they admit Anthropic's calls for the entire organization named by `organization_id`, which can cover the company's other customers. The narrowing comes from the customer's user profile ID, a string beginning with `uprof_` that the company holds. It must accompany each Terraform apply, as the variable `user_profile_id`, whose default is empty.